The name extended thinking refers to a deprecated mode of reasoning in the Claude API that belongs to earlier Claude models. Its defining trait is a fixed token budget. Adaptive thinking, set with `{"type": "adaptive"}` in the `thinking` field, works differently: the amount of thinking adapts to the request, and effort changes how readily and how deeply Claude thinks.